User Experience and Distribution are two of the five categories in the pre-release checklist that the plugin-dev plugin's command-development skill provides in `marketplace-considerations.md` (anthropics/claude-plugins-official). The checklist applies to Claude Code slash commands prepared for marketplace release, and each of these two categories holds five items.

```markdown
User Experience:
- [ ] Clear description
- [ ] Helpful error messages
- [ ] Examples provided
- [ ] First-run experience good
- [ ] Documentation complete

Distribution:
- [ ] No hardcoded paths
- [ ] Dependencies documented
- [ ] Configuration options clear
- [ ] Version number set
- [ ] Changelog updated
```